Most Go calls hand back a value and an error together, so the author of a beekeeping logbook app is puzzled when the call that lists her assistant's past revisions returns a single value. She cannot see where a failure would show up.

The assistant is a Claude Managed Agents agent, a stored and versioned configuration. In the Anthropic Go SDK, `client.Beta.Agents.Versions.ListAutoPaging` returns an iterator, and three of its methods do the work:

```go
iter := client.Beta.Agents.Versions.ListAutoPaging(ctx, agent.ID, anthropic.BetaAgentVersionListParams{})
for iter.Next() {
    version := iter.Current()
    fmt.Println(version.Version)
}
if err := iter.Err(); err != nil {
    panic(err)
}
```

`iter.Next()` serves as the condition of the `for` loop. Inside the body, `iter.Current()` yields one agent version. The missing error comes from `iter.Err()`, which she calls after the loop has ended so that a failed listing is caught.